# Glossary: terms that appear when a Claude Tag API request is refused

The Claude Tag API is a beta for Claude Enterprise organizations only. These five terms come up when it turns a request away.

**Error code.** Errors use the standard Claude API error shape. When one HTTP status has several causes, the response can carry `error.details.error_code`. Read that code when it is there, and rely on the status when it is absent. If you call the API through an SDK or the `ant` CLI, install the latest version before you start diagnosing.

**Enterprise Admin API key.** This is the key that the API expects in the `x-api-key` header. A `401` says that the header was left out or that the API doesn't recognize the key.

**Access error.** An access error is a `403` that carries a code. It comes from the kind of key, the key's scopes, or a change that your organization can't make. One example is `api_key_scope_missing`.

**Uncoded `403`.** Two causes are worth checking. The first is a request sent from a Claude sandbox with restricted network access, which you fix by sending it from outside the sandbox. The second is a customer-managed encryption key (CMEK). In an organization that uses one, any request for a Claude Tag Bundle's repositories, plugins, credentials or domain entries can return `403`, reads included. Your Anthropic account team can tell you which restrictions on Bundle changes apply.

**`retry-after`.** This response header gives the number of seconds to wait after a `429` before you resend. The limit may be one of your organization's Claude Tag API rate limits. On a request that sets up a Slack channel, it may instead be Slack limiting the channel lookup. The wait works the same way for both.